Hiring-screener's onboarding reference, in Anthropic's Small Business plugin, singles out one item on its onboarding checklist above all others: "Confirm access works the day before, not on the morning." The access it names for the new hire is email, keys, alarm code and vehicle. It describes this check as "the single highest-value item on the checklist."